**Does prompt caching help with rate limits, or is it purely a cost thing?**

*We keep bumping into our input-token limit on the Claude API, and most of each request is the same long prefix.*

It can help with both. On the Claude API, cache reads, the tokens served from a cached prompt prefix, don't count toward input-token rate limits on most models. Haiku 3.5 is the documented exception.

For a workload like yours, a request that hits the cache spends much less of the input-token limit than one that misses. That gives you a second reason to keep cache entries alive across gaps in traffic: besides lowering the bill, it can raise your effective throughput.